**Share listings under each result**

Share listings appear beneath each result when a measured latency search on a Claude API workload is handed over. Every kept change gets an entry showing how seconds, quality and cost per task moved when it alone was removed. An entry can lack that measurement if the search ended before the change was taken out. The change's own measured ratio then fills the entry, with a label saying that this is what it is. Additional runs are never billed for the sole purpose of filling the gap.